**What text goes in the result for a `wait` call?**

*The wait tool doesn't produce output of its own, so I'm unsure what to write there.*

Reply with a `tool_result` that describes the state. Anthropic's async tool loop tutorial for the Claude Messages API picks one of three texts. In this Python code, `late_results` holds final results of finished background calls, `running` holds unfinished calls, and `held_seconds` is how long the wait call went unanswered:

```python
if late_results:
    wait_answer = "A result arrived."
elif running:
    wait_answer = f"No news. The wait ended after {held_seconds} seconds."
else:
    wait_answer = "No call is running."
```

Order matters here. The loop answers wait calls only after every new call in the response has started, so a slow tool launched in that same response already counts as running.